# Memo: hosting options for a coding assistant that wants fast mode and task budgets

**To:** Platform team
**Re:** Which provider can serve both Claude features

Our assistant is planned around two features, fast mode and task budgets. Here is how each provider platform handles the pair.

| Platform | Fast mode | Task budgets |
|---|---|---|
| First-party Claude API | Yes | beta |
| Claude Platform on AWS | No | beta |
| Amazon Bedrock | No | No |
| Google Cloud Vertex AI | Limited models | beta |
| Microsoft Foundry | Yes, with conditions | beta |

Both AWS options drop out because neither has fast mode, and Bedrock lacks task budgets as well. Wherever task budgets exist, requests need the beta header `task-budgets-2026-03-13`.

**Vertex AI** restricts fast mode to Claude Fable 5.2 and Claude Mythos 5.2, adding Claude Opus 5.6 only if the Fast Mode docs page lists it for Vertex. Claude Opus 5.5 and Claude Opus 5 do not run fast there.

**Foundry** offers fast mode on Claude Opus 5.5 only when hosted on Azure, and it arrives as its own deployment, `claude-opus-5-5-fast`.

**Model choice.** Fast mode on Claude Opus 5.5 is priced at $8 / $40 and takes no beta flag. Claude Opus 5 costs more at $10 / $50, is still a research preview on the first-party API, and requires `fast-mode-2026-02-01` on Messages API requests. We should not plan on Claude Opus 5.6, which has no fast mode unless the Fast Mode page names it.

**Recommendation:** Claude Opus 5.5 on the first-party API, with Foundry's Azure-hosted `claude-opus-5-5-fast` deployment as the alternative.